# Decision Guide: Where to Act When the Beta Organization API Can't Complete a Task

Some obstacles in the Claude API's beta Organization API are fixed by changing the request. Others are handled in a different product or by Anthropic. The four errors below all return HTTP status 400.

**Did a report return `report_page_too_large`?** Fix it in the request. The page requested has more usage than one page can hold, so lower the `limit` and page through what remains.

**Did you receive `legal_attestation_required`?** Go to claude.ai. Each time an organization enables a connector it has to accept legal terms, and only a signed-in owner can accept them, which puts enabling the connector out of this API's reach. When an owner enables it in claude.ai, the Connector Request is approved.

**Did you receive `approval_required`?** Contact Anthropic support. The organization tried to turn human review off, an action that needs Anthropic's approval for the organization, and that approval is missing. The `field` string in `BetaApprovalRequiredErrorDetails` names the request field that needs it.

**Did you receive `organization_not_eligible`?** Read the error's `message`. The feature isn't offered to this organization. The message either names the kind of organization or, if it names none, directs you to your Anthropic account team.

**Do you want to view or create your own API keys?** Use the API keys page of the Claude Console. Retrieve API Key, `GET /v1/organizations/api_keys/{api_key_id}`, serves programmatic key management: it needs an Admin API key, looks up one key in the organization by ID, and never returns the secret value.